An engineering manager, Ingrid, is reviewing a proposal for an assistant that answers from thousands of paper excerpts. The excerpts are already loaded, and she asks what else must exist before the agent can search them.

The Claude Cookbook tutorial "Claude RAG agents with LangChain v1", published on March 14, 2024, gives a two-item answer for building the knowledge base. The first item is embeddings, which are vector representations of the text. The Python tutorial creates them through LangChain's `VoyageEmbeddings` class using Voyage AI's embedding models, and these need an API key. The second item is a vector database, the place where embeddings are stored and queried. The tutorial uses Pinecone, which requires a free API key. Claude has a different job, serving as the agent's language model with a key of its own, so Ingrid's plan lists three services.